An answer that differs from the expected text in any way earns 0 in the Claude Cookbook tool evaluation notebook published September 10, 2025 (Python, model `claude-sonnet-4-6`). There is no partial credit: the answer taken from the agent's `<response>` tags has to equal the evaluation file's expected answer exactly to earn 1. The comparison is a plain Python equality check converted to an integer:

```python
int(response == task["response"])
```

The function `evaluate_single_task` stores that value under the key `score`.